**Limiting the wait for MCP servers in Claude Code**

Five seconds is the bound that Claude Code 2.1.89 placed on connections to servers given through `--mcp-config`, replacing the earlier behavior of waiting for whichever server was slowest. For runs in `-p` mode that should not wait for MCP connections at all, the release provided a separate switch, `MCP_CONNECTION_NONBLOCKING=true`.